**Nudging an agent to keep working when it tries to finish**

Rosa's documentation agent, built on the Claude Agent SDK for TypeScript, sometimes finishes before updating the table of contents. Her hook on the Stop event notices the omission, but she has been reporting it as an error just to get the agent moving again, which clutters her logs with false failures.

Version 0.3.163 gave Stop and SubagentStop hook events support for `additionalContext` in `hookSpecificOutput`, the part of a hook's return value that is specific to its event. This enables non-error feedback that continues the turn.

Rosa changes her Stop hook to put a reminder about the table of contents in `additionalContext`. The turn carries on with that feedback, and it is not treated as an error. Her SubagentStop hook uses the same field for subagents that finish early. Both need version 0.3.163 or later.